`~/Library/Application Support/Claude Science` is a macOS folder used by the now-closed Claude Science desktop app when it opens in its own window, as opposed to a browser tab. The app keeps window settings and logs there. The folder also holds the window's page storage, and that storage includes message drafts the member has not sent.